A result from a read-only tool that was launched mid-stream on the Claude API is provisional. The tool began when its call's `content_block_stop` event arrived, and it should have run only after the parsed arguments passed a check against its schema. Whether the loop may use that result depends on how the response ends. Every stop reason but one means throwing it away; the exception is `tool_use`.